Kwame maintains both the website and the phone app for a language school, and each one embeds Zoom's support chat. He has learned that the old way of launching links from the chat is on its way out, and he needs to know what to use in its place.

For Zoom Virtual Agent, the Zoom plugin's virtual-agent skill lists three preferred URL launch patterns. They stand in contrast to the `openURL` command JSON payload, which 2024 sample code comments mark as deprecated.

1. DOM anchor links with `target="_blank"`, meaning ordinary links in the page's HTML.
2. `window.open()` in a JavaScript context.
3. Native URL interception in WebView delegates, where the app's own code catches a URL from its embedded web view.

Kwame can use an anchor where a link is plain markup, `window.open()` where a script launches it, and delegate interception in his phone app's WebView.